To read fields like `model`, `mcp_servers` or `capabilities` from the init system message with type information, code that uses the Claude Agent SDK for Python casts `msg.data` to a TypedDict describing the whole payload. Since SDK version 0.2.166, that TypedDict has been `SystemInitData`. The same release introduced its companions: `SystemInitMcpServer`, `SystemInitPlugin` and `SystemInitPluginError` as nested types, plus the `FastModeState` and `FastModeDisabledReason` literals.

```python
from typing import cast

data = cast(SystemInitData, msg.data)
servers = data["mcp_servers"]
capabilities = data["capabilities"]
```